Farid drafts multi-line prompts in Claude Code and wants a single press of Ctrl+X to insert a line break. By default, that key begins several chords, which are multi-keystroke sequences, so Claude Code waits for a second key.

He can reclaim it in `~/.claude/keybindings.json` by setting every default `ctrl+x` chord to `null` in its own context block (`Task`, `PermissionPrompt`, `DiffPanel`, `Pane`, `PaneField` and `Chat`), then binding `ctrl+x` itself to `chat:newline` in `Chat`. Leaving some chords bound keeps the prefix in chord-wait mode for them.

```json
{
  "bindings": [
    {
      "context": "Task",
      "bindings": {
        "ctrl+x ctrl+b": null
      }
    },
    {
      "context": "PermissionPrompt",
      "bindings": {
        "ctrl+x r": null,
        "ctrl+x ctrl+r": null,
        "ctrl+x y": null,
        "ctrl+x o": null
      }
    },
    {
      "context": "DiffPanel",
      "bindings": {
        "ctrl+x b": null
      }
    },
    {
      "context": "Pane",
      "bindings": {
        "ctrl+x left": null,
        "ctrl+x right": null,
        "ctrl+x up": null,
        "ctrl+x down": null,
        "ctrl+x x": null
      }
    },
    {
      "context": "PaneField",
      "bindings": {
        "ctrl+x x": null
      }
    },
    {
      "context": "Chat",
      "bindings": {
        "ctrl+x ctrl+k": null,
        "ctrl+x ctrl+e": null,
        "ctrl+x enter": null,
        "ctrl+x ctrl+a": null,
        "ctrl+x ctrl+s": null,
        "ctrl+x tab": null,
        "ctrl+x ctrl+=": null,
        "ctrl+x ctrl+-": null,
        "ctrl+x ctrl+_": null,
        "ctrl+x =": null,
        "ctrl+x -": null,
        "ctrl+x": "chat:newline"
      }
    }
  ]
}
```